**Q: I assumed listing compliance review cases in the Claude API gave me only the ones still needing a reply. Why am I seeing finished ones too?**

The beta List Review Cases endpoint (`GET /v1/compliance/review/cases`) doesn't filter by status unless you ask it to. Leave out the `status` query parameter and the list mixes open and closed cases.

The parameter takes two values. With `status=open` you get the cases for which Anthropic is waiting for a response. With `status=closed` you get the cases that Anthropic has stopped waiting on. For only the ones still awaiting a reply, use an Admin API key with the `read:compliance_review_cases` scope and send:

```bash
curl "https://api.anthropic.com/v1/compliance/review/cases?status=open" \
    -H 'anthropic-version: 2026-10-21' \
    -H "Authorization: Bearer $ANTHROPIC_API_KEY"
```